**Q: Heartbeat and stop for self-hosted work in the Anthropic Go SDK: same return type?**

They differ. Both methods are under the beta group `client.Beta.Environments.Work` in the Anthropic Go SDK, both are POST requests, and both take the work ID after `ctx`. `Heartbeat` calls /v1/environments/{environment_id}/work/{work_id}/heartbeat and has a dedicated result type, `*anthropic.BetaSelfHostedWorkHeartbeatResponse`. `Stop` calls /v1/environments/{environment_id}/work/{work_id}/stop and returns `*anthropic.BetaSelfHostedWork`.

```go
// hbParams is an anthropic.BetaEnvironmentWorkHeartbeatParams
hb, err := client.Beta.Environments.Work.Heartbeat(ctx, workID, hbParams)

// stopParams is an anthropic.BetaEnvironmentWorkStopParams
work, err := client.Beta.Environments.Work.Stop(ctx, workID, stopParams)
```

One variable can't hold both results unless it has an interface type, so declare `hb` and `work` separately.